**Minimum Java SDK version for tracing Claude requests with Maven**

Version 3.27.0 is the lowest one to declare when a Java application sets up OpenTelemetry spans for its Claude requests. It applies to the Anthropic Java SDK, `com.anthropic:anthropic-java`, written this way in Maven:

```xml
<dependency>
    <groupId>com.anthropic</groupId>
    <artifactId>anthropic-java</artifactId>
    <version>3.27.0</version>
</dependency>
```

Without an OpenTelemetry SDK in the application, printing spans to the console needs two more artifacts, `io.opentelemetry:opentelemetry-sdk` and `io.opentelemetry:opentelemetry-exporter-logging`, both at the newest version on Maven Central.